A community college design instructor wants her students to see what should guide a generative piece before any code exists. She points them to the algorithmic-art skill in Anthropic's anthropics/skills GitHub repository. A skill is a folder of instructions that Claude loads for a specialized task, and this one has Claude write an "algorithmic philosophy," a manifesto for a generative art movement, before writing p5.js code.

The skill lists six essential principles for that philosophy:

- Algorithmic philosophy: a computational worldview to be expressed through code.
- Process over product: beauty emerges from execution.
- Parametric expression: ideas communicate through mathematical relationships, forces and behaviors.
- Artistic freedom: the next Claude gets room to interpret.
- Pure generative art: living algorithms.
- Expert craftsmanship: the result must feel meticulously refined.

The philosophy is later turned into code, so these principles steer what the program does.